# Design note: validating tool identifiers before a request

This note describes a client-side check for tool-related content blocks sent to the Claude API's beta Messages endpoint (`POST /v1/messages`). One shared regular expression is not enough, because the fields have different rules.

| Block | Field | Rule |
|---|---|---|
| `tool_use` | `id` | `^[a-zA-Z0-9_-]+$` |
| `tool_use` | `name` | 1 to 200 characters |
| `tool_use`, `tool_result` | `toolset_name` (optional) | 1 to 64 characters, `^[a-zA-Z0-9_-]+$` |
| `tool_reference` | `tool_name` | `^[a-zA-Z0-9_-]{1,256}$` |
| `server_tool_use` | `id` | `^srvtoolu_[a-zA-Z0-9_]+$` |
| `web_search_tool_result` | `tool_use_id` | `^srvtoolu_[a-zA-Z0-9_]+$` |

**Names.** A `tool_use` name is checked for length. A `server_tool_use` name is checked against a closed list: `advisor`, `web_search`, `web_fetch`, `code_execution`, `bash_code_execution`, `text_editor_code_execution`, `tool_search_tool_regex`, `tool_search_tool_bm25`. Both blocks also need an `input` map and may carry `cache_control`.

**Callers.** The optional `caller` on `tool_use` and `server_tool_use` records who invoked the tool. For `direct`, an invocation by the model itself, there is no further field. `code_execution_20250825` marks an invocation generated by a server-side tool, and its `tool_id` must match `^srvtoolu_[a-zA-Z0-9_]+$`. `code_execution_20260120` also needs a `tool_id` string.

**Toolsets.** `toolset_name` gives the family of a toolset member on `tool_use`, and the family of the paired call on `tool_result`, so the two values can be compared.

**Nested content.** The validator descends into `tool_result` content arrays, where `tool_reference` blocks can appear with an optional `cache_control`. For `web_search_tool_result`, it accepts an error object or an array of `web_search_result` items having `encrypted_content`, `title`, `url` and optionally `page_age`.